**Got an `invalid_request_error` mentioning "many-image requests". All my images are under 8000x8000. What gives?**

The 8000x8000 px maximum is the general ceiling for each image sent to Claude, but it isn't the only one. Once a single Claude API request holds more than 20 images, a stricter per-image dimension limit takes over, and it covers every image in that request, including the first 20. An image that exceeds it is rejected with the error that you saw. The message also states the current limit in pixels, so read the figure from there. To fix it, resize so that neither dimension exceeds 3,000 px, or send 20 or fewer image and document blocks.